**One of our customers will be served through the Claude API on some days and through Microsoft Foundry on others. Do I have to track two user profile IDs for them?**

No. Create that customer's user profile in the Claude API organization that already serves your end customers, and do the same for every other customer. Each one then has a single profile and a single ID across the Claude API, Microsoft Foundry, Amazon Bedrock and Claude Models on Google Cloud (Google managed).

Two other places look tempting, and both are wrong. Don't set up a new organization for each platform and create profiles there. If your company has a separate organization for its own usage, don't create them in that one either. Settle this before linking anything, because you can't unlink an account or project yourself.